**Q: I'm the Owner of our Claude organization. If I switch on the Slack connector, everyone's connected automatically, right?**

Not quite, because enabling the Slack connector has two stages. Your part happens once: go to **Organization settings > Connectors** in claude.ai (claude.ai/admin-settings/connectors) and enable the Slack connector for the organization. After that, each member connects their own account, which they do from **Customize > Connectors** in claude.ai.

Two conditions apply before you start. The connector, which lets Claude in claude.ai search your workspace's channels, direct messages, and files, is available on Team and Enterprise plans. The Claude app in Slack must also be installed before you enable it.